What is the tool called, what is it for, and which inputs does it take? A developer defining their own tool for the Claude API has to answer all three questions, and each answer has its own required field. The label goes in `name`, the explanation of purpose goes in `description`, and the shape of the inputs, written as JSON Schema, goes in `input_schema`.

```json
{
  "name": "send_email",
  "description": "Send an email message to a recipient",
  "input_schema": {
    "type": "object",
    "properties": {
      "to": {"type": "string", "description": "Recipient address"},
      "body": {"type": "string", "description": "Message text"}
    },
    "required": ["to", "body"]
  }
}
```